A product manager named Farouk spent hours refining the rules in a Claude Cowork project that he created from a folder on his laptop, including links to specs in Google Drive. Hearing that Claude Desktop moves such local projects into the Claude account, he starts saving the rules into a text file.

The move carries them over. The project's name, description, and instructions go to his account, Google Drive links included. A copy of the project's memory also moves, if memory is on for his account. If the local project is linked to a project in Claude, its description and instructions go into that linked project instead, so Farouk should check there.

The move is automatic on Pro, Max, and Ultra plans. On Team and Enterprise plans it happens once Chat and Cowork unified is on for him.